**Question:** We may switch SPIFFE vendors later. Would the `sub` and `aud` claims in the tokens we present to Anthropic work differently afterward?

**Answer:** No, both are pinned down by SPIFFE itself. The JWT-SVID spec, which covers SPIFFE's signed JSON Web Tokens, defines `sub` as the workload's SPIFFE ID, a URI shaped like `spiffe://<trust-domain>/<path>`. The SPIFFE Workload API requires the caller to supply `aud` when it fetches the token, and for the Claude API you always request `https://api.anthropic.com`. These two claims are therefore the same across implementations.

The claims to recheck with a new vendor are `iss` and `iat`. Anthropic's Workload Identity Federation requires them, yet the JWT-SVID spec mandates neither, so the new issuer must be configured to populate both.